**`onFailure` in a hook that checks tool calls through a local MCP server**

`onFailure` decides what Claude Code does when a hook's check can't run. A hook can check tool calls through a local MCP server, and that server doesn't start while **Allow local MCP servers** is off in the Enterprise Admin Console. With `onFailure` set to `block`, Claude Code refuses every call that the hook matches. Otherwise, calls run without a prompt if the permission rules or permission mode allow them. Interactive terminal sessions start in Auto mode by default, unless **Allow Auto mode** is off. Adding the server's command to `allowedMcpServers` in the console's **Claude Code** JSON keeps the check working.